So that the home screen of the ESP32 desk pet in Anthropic's claude-desktop-buddy repository does not loop a single clip, its example character pack supplies nine variants for the idle state. The screen rotates among them, showing different blinks and glances. The pack that does this is bufo, the frog character kept in `characters/bufo`.